**Q: I use Subtotal: For Shoppers with Claude and want to cut off one brand. Am I right that my only option is to unlink the whole retail account?**

No, you have two separate options. The Subtotal: For Shoppers plugin lets you stop a brand from receiving a linked account's purchases, and it also lets you disconnect the account itself. For a single brand on your Amazon account, for example, you can ask Claude to stop that brand from receiving the account's purchases. Disconnecting the Amazon account is a different request. The plugin's listing in the Claude marketplace says that Claude asks you to confirm both of these actions first, so expect a confirmation question before either one is carried out.